Commands that worked earlier in the day now come back with 401 for the admin of a ferry-timetable app. She had signed in from her terminal and changed nothing since.

Interactive tokens for Claude Platform's Admin API are short-lived, and the fix with the `ant` CLI has two stages. First she refreshes `ANTHROPIC_AUTH_TOKEN`, the variable holding her `org:admin` access token, by rerunning the export:

```bash
export ANTHROPIC_AUTH_TOKEN=$(ant auth print-credentials \
  --profile admin --access-token)
```

If requests still return 401, she signs in again and then repeats that export. The login must be the same `ant auth login` command she used originally: `ant auth login --profile admin --admin`, or the version with `--scope "org:admin"` in place of `--admin` if that was how she signed in.